A fitness-coaching app appends system messages during a chat to update instructions and add tools. Some turns go to Claude Sonnet 5, which doesn't accept `role: "system"` messages. The developer's first idea is to delete them from the saved conversation so that one history works everywhere.

Filter the outgoing request instead. On the Claude API, the usual rule for preserved thinking is to send identical `messages` to every model, and this case is its one exception:

1. Build Claude Sonnet 5's request without the `role: "system"` messages.
2. Put the instructions and tools still in force into that request's top-level `system` and `tools`.
3. Leave the stored history intact, system messages included.
4. When a model that accepts them takes over, send the full history again.

The omission applies only to requests for the model that doesn't accept these messages.